**Quick one: if I give Claude a Zod schema, do I still have to run the response through Zod myself?**

You don't, provided you use the Anthropic TypeScript SDK's `zodOutputFormat(zodObject)` with `client.messages.parse()`. The helper creates a JSON schema output format from your Zod schema, and the response is then validated and parsed using Zod.

```ts
import { zodOutputFormat } from '@anthropic-ai/sdk/helpers/zod';
import { z } from 'zod/v4';

const NumbersResponse = z.object({ primes: z.array(z.number()) });

const message = await client.messages.parse({
  model: 'claude-sonnet-5-6',
  max_tokens: 1024,
  messages: [{ role: 'user', content: 'What are the first 3 prime numbers?' }],
  output_config: { format: zodOutputFormat(NumbersResponse) },
});
```

The parsed object is available as `message.parsed_output`, for example `message.parsed_output?.primes`.